# Decision Guide: Choosing Inputs for Agent Approval Check

Agent Approval Check (anthropics/claude-code-action) requires human approvals on pull requests with AI-agent commits. These questions lead to the input to set.

**Is two the right number of approvers?** `required_approvals` defaults to `2`; change it for a different count of distinct humans.

**Do other agents work in the repository?** List their committer emails in `agent_emails` (default `noreply@anthropic.com`) and their logins in `agent_logins` (default `claude[bot],claude-code[bot]`). A listed login is treated as an agent both as PR author and as approving reviewer.

**Should some account's approvals be ignored?** Put the login in `excluded_approvers`, which is empty by default.

**Can some PRs skip the gate?** `exempt_path_prefixes` auto-passes PRs that touch only the listed prefixes. `exempt_head_branches` auto-passes head branches matching a glob, but the README advises leaving it empty: branch names are attacker-controlled and are not a safe place to encode trust. Neither input has a value by default.

**Which base branches are gated?** `protected_bases` defaults to the default branch. Statuses on GitHub belong to a SHA, so the action won't post one on a PR targeting a base outside this list, and it holds back `success` while another open PR to a protected base has the same head commit. Without that guard, turning one PR green would unblock its sibling.

**Would a file suit better than inline inputs?** `config_file` takes the path of an agent-identities YAML file that replaces them. The workflow must then check out the base branch to read it, which `actions/checkout` does by default under `pull_request_target`. Checking out the PR head ref would hand the config to the PR author, who could bypass the check.

**Is a custom token needed?** `github_token` defaults to `${{ github.token }}`. Whatever token is used needs `statuses:write` and `pull-requests:write`.